Switching fast-speed traffic from Claude Opus 5.5 to Claude Opus 5.6 will not open up a fresh allowance when the platform offers the faster speed for both models. Capacity planning there should add the two models' fast usage together. The reason is that, on such platforms, Claude Opus 5.5 and Claude Opus 5.6 share a single fast mode rate limit, which is itself separate from standard rate limits.